An invoice-processing pipeline insists that Claude always call its extraction function. That worked on Claude Fable 5. After the switch to `claude-fable-5-2`, both the extraction step and the step that estimates token usage beforehand fail with a 400 `invalid_request_error`.

The cause is forced tool choice. The `tool_choice` parameter governs whether and how Claude calls tools, and Claude Fable 5 takes four types: `auto`, `none`, `any`, and `tool`. Claude Fable 5.2 rejects the two that force a call, `{type: "any"}` and `{type: "tool", name: "..."}`. The token counting endpoint refuses them in the same way, which explains the second failure.

The pipeline should use `auto` and name the extraction tool in its instruction. Blocking tools is still permitted: for a turn where Claude Fable 5.2 must not call any, `tool_choice: {"type": "none"}` continues to work.